**`effort` reduction: the opening move in a three-step sequence**

`effort` is a Claude API setting that exchanges cost for intelligence. It is lowered first when thinking and tool calls dominate spend and the project's eval (a fixed test set that scores output quality) shows headroom. The sequence is:

1. Reduce `effort`.
2. Check whether the current model tier has a newer model.
3. Drop one model tier, then sweep `effort` again on the new model.

Every reduction is a direct capability trade, so move one notch at a time and confirm each step against the eval.